**`session.usage` at a budget pause**

`session.usage` is the Claude Managed Agents (beta) event that carries a session's cumulative usage and list cost, meaning its spend at public list rates. When a session reaches its budget, this event always comes immediately before the `session.status_idle` event whose `stop_reason` is `budget_reached`. Earlier still on the event stream, a `session.thread_status_idle` event with `budget_reached` is emitted as each thread pauses.